**Container ID: reusing a code execution sandbox (Python SDK)**

The container ID from an earlier Claude API response, passed in the top-level `container` parameter, makes the code execution tool reuse that container, so files Claude created remain available. With `code_execution_20260120` or later plus programmatic tool calling, Python interpreter state persists too, except on Claude Haiku 4.5, where neither REPL state persistence nor programmatic tool calling is available.

```python
import anthropic

client = anthropic.Anthropic()
tools = [{"type": "code_execution_20250825", "name": "code_execution"}]

first = client.messages.create(
    model="claude-opus-5-6",
    max_tokens=4096,
    messages=[{"role": "user", "content": "Save today's date to '/tmp/date.txt'"}],
    tools=tools,
)

second = client.messages.create(
    container=first.container.id,
    model="claude-opus-5-6",
    max_tokens=4096,
    messages=[{"role": "user", "content": "Read '/tmp/date.txt'"}],
    tools=tools,
)
```